**Our summarizer runs on a worker while the chat carries on. The replies Claude gave in the meantime are newer than the summarized part, so their thinking is safe, right?**

No. On Claude models with preserved thinking, such as Claude Fable 5.1, the prefix check compares each thinking block with the conversation that produced it, and turns Claude generated while your code summarized in the background fail it. Two other patterns fail the same way: turns you keep by pausing after compaction at a token threshold, and turns that follow a cut in the conversation.

For all three, either remove the `thinking` and `redacted_thinking` blocks from those turns, or send `prefix_mismatch_behavior: "drop_block"` (beta) on every request that includes them. Claude reads those turns without that thinking, and output tokens can increase.